Nothing in the sheet is to be altered until the user has seen what Claude intends to do. The preview takes the form of a summary table whose headings are Column, Issue, Count and Proposed Fix. This requirement is set by clean-data-xls, the spreadsheet-cleaning skill in the financial-analysis vertical plugin of Anthropic's anthropics/financial-services GitHub repository.